The `Authorization` header, set on one request to `Bearer` plus another key, sends that key for the request in the Python, TypeScript, PHP and Ruby SDK versions for Claude API version `2026-10-21`. Go has a request option for it, `option.WithAPIKey`.

```python
extra_headers={"Authorization": f"Bearer {other_key}"}
```

```typescript
headers: { Authorization: `Bearer ${otherKey}` }
```

```php
'extraHeaders' => ['Authorization' => "Bearer {$otherKey}"]
```

```ruby
extra_headers: {"authorization" => "Bearer #{other_key}"}
```

```go
client.Messages.New(ctx, params, option.WithAPIKey(otherKey))
```